An advisor named Kenji has just told Claude which of his two client-record systems to trust for one family. He doesn't want to answer the same question next quarter.

The `pre-meeting` skill in Anthropic's Claude for Financial Advisors plugin tells Claude to offer a way to save that book-of-record choice. The offer opens the reply that takes his answer, before Claude's first read to the system he named. The line to save is:

"For the [household] household, treat [system] as the book of record for [data type]. Don't ask me to choose again for this household."

Kenji pastes it, with the household, system and data type filled in, into **Settings → General → Instructions for Claude**. He has to do this himself because Claude can't write those settings, and the skill tells Claude never to offer to save the line itself or to say that it has.